# Host files and container paths in the MCP tunnels quickstart

The Docker Compose quickstart for MCP tunnels on Claude Platform (a research preview feature that requires requested access) keeps its inputs on the host and hands them to containers at start. Three inputs arrive as read-only mounts, and one arrives from the shell.

**Proxy configuration.** You write `./config/mcp-proxy.yaml`, but the `mcp-proxy` container reads it under another name, `/etc/mcp-gateway/config.yaml`. The container's image comes from Anthropic's public registry and is pinned by sha256 digest.

```yaml
mcp-proxy:
  image: us-docker.pkg.dev/anthropic-public-registry/images/mcp-proxy@sha256:d243d30642d39857a0579e465cb3b9bf3ae7c1141e83143bb6856777a31467a5
  volumes:
    - ./config/mcp-proxy.yaml:/etc/mcp-gateway/config.yaml:ro
    - ./data:/data:ro
```

**Certificate and key.** The second mount exposes the host's `./data` directory as `/data`. That is why the proxy configuration says `cert_file: /data/tls.crt` and `key_file: /data/tls.key`. Both are container paths, and the files behind them are `data/tls.crt` and `data/tls.key` on the host.

**Sample server code.** The `hello-mcp` service starts from the `python:3.13-slim` image. Its Python script is mounted read-only into `/app`, and the `mcp` package is installed when the container starts:

```yaml
hello-mcp:
  image: python:3.13-slim
  working_dir: /app
  volumes:
    - ./hello_server.py:/app/hello_server.py:ro
  command: sh -c "pip install --quiet mcp && python hello_server.py"
```

**Tunnel token.** The token copied from the Claude Console is not written into `docker-compose.yaml`. The `cloudflared` service has a bare `- TUNNEL_TOKEN` entry under `environment`, which is a name with no value. The value is set in the shell, with `export TUNNEL_TOKEN='eyJ...'` on macOS and Linux or `$env:TUNNEL_TOKEN = "eyJ..."` in PowerShell.